**Q: I'm new to security investigations and not sure where I'd even start after adding Reco to Claude. Does it come with any ready-made routines?**

It comes with four. Reco's listing in the Claude marketplace calls them guided workflows, and they accompany the MCP server that connects Claude to your Reco tenant:

1. Resolving an identity across systems.
2. Investigating recent activity.
3. Running a compliance gap analysis.
4. Surfacing your highest-severity open issues.

For a general question about what is most serious, the fourth workflow fits, because it brings up the open issues with the highest severity. For a question about one identity that appears in several systems, the first applies. These workflows sit alongside plain-language queries over live Reco security data.